`--console` is a flag for `claude auth login` that Claude Code 2.1.79 added for authenticating with the Anthropic Console, which uses API billing.

```bash
claude auth login --console
```

That release also added `/remote-control` to Claude Code in VS Code. The command bridges a session to claude.ai/code so that it can be continued from a browser or a phone.